**The Eight-Category Launch Review Framework: An Overview**

Anthropic's GitHub repository anthropics/claude-for-legal contains the Product Counsel plugin, whose directory is product-legal. Its launch-review skill carries a reference document titled the Eight-Category Launch Review Framework. Although the title says eight, the file is named seven-category-framework.md. The framework is adapted from internal product-legal practice and serves as the default for teams that have no framework of their own.

Each category has two fixed parts. A key question states what the reviewer is looking for, and an auto-skip condition states when the category can be passed over. The categories, in order, are:

1. Contractual commitments
2. Privacy
3. Security
4. IP
5. Third-party interactions
6. Regulatory / sector-specific
7. Marketing claims
8. AI governance

Marketing claims, the seventh, shows the pattern at its shortest. Its key question is "Any claims that need substantiation?", and for the substance it refers to a separate skill, marketing-claims-review. A launch with no marketing component, such as a silent launch, an internal feature or a flag flip, skips it.

The framework describes its categories as stable framing concepts, but the severity of a finding is not fixed. Whether an issue inside a category counts as "Needs work" or as a "Blocker" depends on the jurisdictions that apply, the sector regimes involved, and the company's own calibration, which is kept in `~/.claude/plugins/config/claude-for-legal/product-legal/CLAUDE.md`. Before concluding that a particular fact pattern is or isn't a problem, Claude is told to research the regulatory regimes that apply to the product's sector, audience and jurisdictions.